A Python developer turns on Claude's MCP connector (beta), which calls tools on remote MCP servers with Anthropic making the connection, by passing the string `mcp-client-2025-11-20` in `betas`. A Go developer reaches for a typed constant for the same flag. The deprecated one carries the suffix `...2025_04_04`, so the date at the end tells the two apart. The current constant in the Go SDK is:

```go
anthropic.AnthropicBetaMCPClient2025_11_20
```